**What is the response shape of List Project Tag Values?**

*Writing a parser for the Claude Admin API call that lists a project tag key's values. What are the top-level fields, and how do I know I've reached the end?*

There are two. `data` is an array of `BetaProjectTagValue` objects holding the values on the current page, sorted by their lower-case form. `next_page` is either a string or `null`. As a string, it's an opaque cursor: pass it as the `page` query parameter to get the next page, without trying to interpret it. A `null` means no more results remain. The call is `GET /v1/organizations/apps/project_tag_keys/{project_tag_key_id}/values`, in the project tags Admin API, which is in beta for eligible Claude Enterprise organizations.